**Q: After adding RAG and a quote tool, our Claude support chat lags. In what order should I try the speed fixes?**

Work through two steps. First, lower the effort level on the model you already use, such as Claude Opus 5.6, the recommended starting model for support. That is the first lever for faster replies.

Second, if retrieval-augmented generation (RAG), tool use or long prompts still make replies too slow, try Claude Haiku 5.5. Your setup includes two of those three causes, so this step may apply to you. Claude Haiku 5.5 is fastest at `low` effort, a setting that suits chat and short tool tasks. Model choice remains a trade-off among cost, accuracy and response time, so weigh all three when you switch.